**I'm calling the Claude Enterprise project tag endpoints over raw HTTP, while a coworker uses the SDK. Is there anything extra I have to send that she doesn't?**

There is. Project tags are in beta, so each request to these Admin API endpoints must carry `ce-project-tags-2026-10-09` in the beta header. Over raw HTTP, adding it is your job, on every call.

Your coworker can skip that step because the SDK sends the value on her behalf. The `ant` CLI does the same. Anyone taking the SDK or CLI route needs the latest version of that tool, so she should update before starting.